**I run a small landscaping crew and I'm new to this plugin. Do I have to type a command name to get payroll help, or can I just say I'm worried about Friday?**

You can just say it. The plan-payroll skill in Anthropic's Small Business plugin is written for small business owners whenever payroll is the worry, and its description lists everyday phrases that should bring it up: "can I make payroll," "payroll is due Friday," "plan payroll," "will I have enough to pay the crew," and "I need to run payroll but money is tight." The plugin's README says owners don't need to memorize anything, since a router picks the right skill from a plain-English request.